# veloVI Compared with scVelo

scVelo and veloVI both estimate RNA velocity, the predicted future state of cells based on spliced and unspliced RNA. The scvi-tools skill in Anthropic's bio-research plugin (knowledge-work-plugins repository) has a veloVI reference that contrasts them in principle and shows how to compare them on one dataset.

**In principle.** The reference groups scVelo with velocyto as traditional methods. It says that they are sensitive to noise, do not handle batch effects, and assume a steady-state or dynamical model. Its answer for veloVI is a set of three features: probabilistic modeling, better uncertainty quantification and integration with the scVI framework.

**In preparation.** The scvelo package, imported as `scv`, is used in the veloVI workflow too. It filters and normalizes the data with `scv.pp.filter_and_normalize(adata, min_shared_counts=20, n_top_genes=2000)`, and afterwards `scv.pp.moments(adata, n_pcs=30, n_neighbors=30)` computes the moments for the scVelo comparison.

**In computation.** Standard scVelo is run in dynamical mode and its graph is built without a `vkey` argument. The veloVI graph points to the layer that holds the trained model's velocities.

```python
# scVelo
scv.tl.velocity(adata, mode="dynamical")
scv.tl.velocity_graph(adata)

# veloVI
scv.tl.velocity_graph(adata, vkey="veloVI_velocity")
```

**In plotting.** The reference draws two `scv.pl.velocity_embedding_stream` plots side by side on the UMAP basis, titled "scVelo" and "veloVI". The veloVI panel is selected by passing `vkey="veloVI_velocity"`. For a cell-by-cell view of veloVI instead of streamlines, `scv.pl.velocity_embedding` draws individual arrows:

```python
scv.pl.velocity_embedding(
    adata, basis="umap", vkey="veloVI_velocity",
    arrow_length=3, arrow_size=2, color="cell_type"
)
```